**Skill or plugin? I want my lab to reuse my Claude Science analysis steps.**

For one pipeline, save it as a skill. Everyone in your lab can then run the same steps on their own data. An RNA-seq pipeline with its scripts, package versions, and quality control thresholds is a typical example.

Make a plugin when you want to bundle several skills together with the connectors they use.

Sharing either one needs a Team or Enterprise plan. You share a skill from your skills page (https://claude.ai/customize/skills/yours) and a plugin from your plugins page (https://claude.ai/customize/plugins/yours). In both cases you open the item's menu, select **Share**, and add your teammates.